A programmer opens the top of a downloaded billing-edit file and sees a copyright notice sprawling over several lines, followed by a column name broken across two lines. He wants to know how such a file becomes a usable table.

This is the file behind the `mue` table in the fraud-detection skill of Anthropic's anthropics/healthcare repository, whose detectors check NCCI MUE edits. Row 1 is a multi-line quoted AMA copyright cell in Latin-1. Row 2 is the header, with an embedded newline in `"HCPCS/\nCPT Code"`.

The skill skips both rows, sets the encoding, turns strict mode off and supplies explicit columns:

```
opts: {skip:2, encoding:'latin-1', strict_mode:false, columns:{…}}
```

A `select` then parses the `mai` integer out of strings like `"2 Date of Service Edit: …"`, so that value lands in DuckDB as the number 2.